**The regime test in a Claude cost search**

The regime test is a second role of the entry into a Claude model × effort staircase walk, which starts on the top model row at low effort. If every cell in that row fails the pre-registered quality floor, the eval sits at or above the models' capability frontier. Upgrading is then a question of quality and not of cost. Stop searching for savings and say so.